**`Hub`, `run_agent`, `run_team` and `run_spawn_lead`**

`Hub`, `run_agent` and the two team runners make up the reusable scaffolding of the Claude Cookbook recipe "Async multi-agent orchestration" (June 2026), which runs on the Anthropic Python SDK and asyncio. `Hub` is the class that holds each agent's inbox and status, and `run_agent` runs a single agent. `run_team` sets up the fixed N-agent team with peer messaging, while `run_spawn_lead` sets up a lead that spawns subagents dynamically. Everything beyond these pieces is the developer's own task and tools.